**Which line keeps other Microsoft tokens out**

A security reviewer at an engineering firm is reading a proposed AWS role. It accepts sign-ins from the company's Microsoft tenant, and he wants to know what stops any other token from that tenant from using it.

In the Bedrock setup for the Claude Office add-in, run by Anthropic's claude-for-msft-365-install plugin, the answer is in the trust policy of the `ClaudeBedrockAccess` role. It allows `sts:AssumeRoleWithWebIdentity` for the Entra OIDC provider, with a `StringEquals` condition on the issuer's `aud` (audience) value:

```bash
"Principal": {"Federated": "'"${PROVIDER_ARN}"'"},
"Action": "sts:AssumeRoleWithWebIdentity",
"Condition": {
  "StringEquals": {"'"${ISSUER}"':aud": "'"${CLAUDE_APP_ID}"'"}
}
```

Here `ISSUER` is `login.microsoftonline.com/${TENANT_ID}/v2.0`, `PROVIDER_ARN` is the OIDC provider's ARN, and `CLAUDE_APP_ID` is the client ID of the app that the add-in signs in as. The plugin's setup guide calls the `aud` condition the security boundary: only tokens Azure minted for the Claude add-in can assume this role.